You have 2 minutes after a test tool call to look up its result when you verify a Claude Enterprise MCP tunnel deployed with Docker Compose. The evidence is in the log of the tunnel stack's proxy, which is named `mcp-proxy`, and the lines that matter contain the text `request completed`. This command reads the last 2 minutes of that log and keeps only those lines:

```bash
docker compose logs --since 2m mcp-proxy | grep "request completed"
```